**How to choose a template with /demand-draft**

The /demand-draft skill, part of the litigation-legal plugin in Anthropic's claude-for-legal repository, turns a completed demand intake into a draft letter for attorney review. After the pre-draft checklist is done, it tells Claude to pick a template in two steps.

**Step 1. Look for a seed doc.** A seed doc is a document provided to serve as the pattern for a given type of demand. Claude opens `~/.claude/plugins/config/claude-for-legal/litigation-legal/CLAUDE.md`, goes to Demand-letter practice, and checks the seed-doc table for the demand type named in the intake. If one is provided, Claude reads it and treats it as the template, matching its structure, tone, signature block, privilege markings and typical section ordering.

**Step 2. Fall back to a soft template.** Soft templates are skeletons of headings and expected content, used only when no seed doc exists. There are five: payment demand, breach/cure notice, cease and desist, employment separation demand and preservation demand. The skill says to deviate from them when the facts require.

For a payment demand, the skeleton order is:

1. Parties and relationship context, in one paragraph
2. The obligation, its origin (contract section, invoice or order) and dates
3. The default: what is owed, when due, what happened or didn't
4. Specific amount, deadline and payment method
5. Consequences: referral to counsel, interest, fees, collections, litigation
6. Preservation notice, if relevant
7. Signature block

For a breach/cure notice, the order is:

1. Parties and agreement, with effective date
2. The obligation allegedly breached, by contract section and in plain language
3. The breach: specific facts, dates, available evidence
4. What would cure it, and a cure period from the contract or a reasonable one
5. Consequences of failing to cure: termination, damages, contract remedies
6. Preservation of rights
7. Signature block